Two score summaries sit side by side on Lena's screen. She added one review rule about database migrations, the second run caught slightly more bugs, and she is about to start working out by hand whether the gap is real.

She doesn't need to. `/eval-builder`, the Claude Code command that runs `/code-review` on past pull requests and checks which known bugs it reports, makes the comparison. When Lena reruns the eval after adding a rule to `REVIEW.md`, the review rules file, Claude shows whether the scores changed by `more than chance` and recommends whether to keep the rule.

If noise (comments on healthy pull requests) dropped, she should ask Claude which comments disappeared, because some may have been real bugs. `/eval-builder` is in public beta and requires a Claude subscription and Claude Code v2.1.346 or later.